**Which load settings are shared out among processes**

Asking the MCP Inspector CLI for a `--load-concurrency` of 400 and a `--load-rate` of 4000 over four processes gives each process 100 calls in flight at 1000 calls per second; `--load-requests` is divided the same way. A 60-second duration, a warm-up, a scenario or argument rows are not divided, and every process uses them as written. Sign-in happens once on the CLI's initial connection, after which the child processes rely solely on stored credentials. This is the behavior of `--load-workers <n>`.